**When another organization's settings replace a computer's hooks and deny rules**

A computer's managed settings, hooks and deny rules included, can give way to another organization's server-managed settings in an interactive Claude Code terminal session. A prompt isn't guaranteed. The developer sees one only when the incoming settings contain an item that needs approval, like hooks or environment variables, and that they haven't accepted earlier. The MCP servers in the incoming settings stay unloaded. In Claude Code 2.1.337 and later, this describes an organization that isn't listed in the computer's `allowedAdminConsoleOrgUUIDs` setting.